# Questions and Answers: Error Codes for Claude API Project Tag Keys

**What are these errors about?**
They concern project tag keys, the named tags of an organization for which projects hold values. The keys are reached through the Claude API's beta organization endpoints under `/v1/organizations/apps/project_tag_keys`.

**How many error codes are documented, and what status do they use?**
There are seven, and HTTP status 400 applies to all of them, so the status alone does not identify the problem. The `error_code` does, and each code has a matching `details` object that carries it.

| `error_code` | `details` object |
|---|---|
| `tag_key_archived` | `BetaTagKeyArchivedErrorDetails` |
| `tag_key_not_list` | `BetaTagKeyNotListErrorDetails` |
| `tag_value_archived` | `BetaTagValueArchivedErrorDetails` |
| `tag_value_not_on_list` | `BetaTagValueNotOnListErrorDetails` |
| `too_many_listed_tag_values` | `BetaTooManyListedTagValuesErrorDetails` |
| `too_many_unlisted_tag_values` | `BetaTooManyUnlistedTagValuesErrorDetails` |
| `unknown_tag_key` | `BetaUnknownTagKeyErrorDetails` |

**Which code points to a wrongly written key name?**
That is `unknown_tag_key`. It appears when a key in `tags` is not an exact match for the name of one of the organization's tag keys. Capitalization matters, because the comparison is case-sensitive.

**Which code points to a value that is missing from a key's active list?**
`tag_value_not_on_list` covers this case. The key takes only its active listed values, with one exception for the value that the project already has. A new value has to be added to the list first.

**What if `tag_value_not_on_list` involves a value that was archived?**
Such a value must be made active again, and that is done in claude.ai's settings.